**Stopping a copied Claude Code session from editing the original's files**

A copied conversation could end up editing the worktree or checkout that the original session was still working in, since Claude Code gave it no instruction to keep apart. That changed in v2.1.221. The copy was directed to set up a separate worktree before touching code and to leave the original's worktree alone. When its task extended the original's work, it was to start a new branch from the original's branch. These instructions, subject to specific conditions, go to sessions made with `/fork`, which show up in agent view (research preview).